**Persisting `BetaFallbackState` between workers?**

*Each turn may land on a different process. How do I carry over which fallback model took over?*

Save the index. In the Claude SDKs' client-side refusal fallback middleware (beta), `BetaFallbackState` tracks the position of the fallback entry that took over, and it exists only in memory. Store its index, then set that value on a new state in the next process.

| SDK | Index |
| --- | --- |
| Python, TypeScript, PHP, Ruby | `index` |
| C# | `Index` |
| Go | `Index()` and `SetIndex()` |
| Java | `index()` |

A Python worker would restore a stored value like this:

```python
state = BetaFallbackState()
state.index = saved_index
```

The value is a list position, so a state used with a shorter fallback list raises an error.